# Support ticket: reviewers were granted the wrong folder

**Setting.** A company on Claude Platform supports customers who hold their own Google Cloud Storage buckets for Enterprise Frontier Safeguards (EFS).

**Customer (Mateo):** I ran both `terraform` commands for our bucket. I then granted our reviewers access under `<organization ID>/`, the way another EFS page shows it. Is that right? Also, the Cloud Storage setup steps include work outside Google Cloud. Should I do that too?

**Support (Anneke):** Change the grant. Because you hold the bucket as our customer, your folders are under `<organization ID>/<user profile ID>/`. That longer path applies to the access that you give reviewers, to `safeguards-data/slab/`, and to `review-responses/`, which is where Anthropic reads your responses to Safety Cases.

On the second question, do only the Google Cloud steps, using the Terraform file and the two commands that we sent. Those commands carry your user profile ID. Everything else on that page is ours, and any failure comes to us.

**Customer:** Understood. I can confirm that the setup ran. Can you test it now?

**Support:** In 10 minutes. Google Cloud Storage grants need that long to take effect, and then I'll click **Test setup** in the Claude Console.

**Internal note.** Each Google Cloud customer gets three items from us: the Cloud Storage setup steps, the Terraform file and the two `terraform` commands. Mateo received all three, but our message left out the folder prefix, so it now goes in the same message. For buckets that we finish through the Admin API, the 10-minute wait comes before activation. The Amazon S3 steps have no such wait.